**Q: I suspect having fast mode on is why my new Claude Code sessions still open on Opus 5.5. Is that a real thing?**

Yes, where Opus 5.6 can't run fast. Claude Code 2.1.354 changed new terminal and VS Code sessions that have fast mode on so that, in those places, they stay on Opus 5.5. To switch, pick Opus 5.6 in the model menu.

The same release extended where Opus 5.6 can run fast. It added fast mode for Opus 5.6 on Google Cloud's Agent Platform (Vertex) and on Claude Models on Google Cloud (Anthropic managed).